**We ship two products: an autonomous fixer and a cautious code reviewer. Can prompting give Claude opposite defaults in each?**

Yes. On Claude's latest models, including Claude 4.6 and later, the lean toward acting or advising is steerable. For the fixer, add a `<default_to_action>` block to the system prompt telling Claude to implement changes, infer the most useful likely action when intent is unclear, and use tools to discover missing details instead of guessing. For the reviewer, use this:

```text
<do_not_act_before_instructions>
Do not jump into implementation or change files unless clearly instructed to make
changes. When the user's intent is ambiguous, default to providing information, doing
research, and providing recommendations rather than taking action. Only proceed with
edits, modifications, or implementations when the user explicitly requests them.
</do_not_act_before_instructions>
```